**One skip message does not serve both toolsets**

A custom loop that handles both browser and desktop calls from Claude cannot reuse a single message for skipped calls, because the wording for browser calls differs from the wording for computer calls. On the desktop side, a failed call means the remaining computer calls of that turn are answered without being run. Copy the wording that the SDK's tool runner uses for the beta computer toolset (Python and TypeScript) character for character: `Not executed: an earlier computer action in this turn failed.`